**Festival lineups, details and charts in Claude**

Festivals are one of four subjects, with artists, tracks and charts, that a music plugin in the Claude marketplace on claude.com brings into Claude. Its festival tools are named for a lineup (`get_festival_lineup`), for details (`get_festival_details`) and for a chart (`get_festival_chart`). The same tool list includes `get_reference_data`, which sits outside the festival group. All four come with the plugin called Viberate music data.